**The `Stop` hook event in Claude Code**

`Stop` is one of the hook events in Claude Code. Hooks are user-defined handlers, such as shell commands or HTTP endpoints, that execute automatically at specific points in a session. The `Stop` event runs when the main Claude Code agent has finished responding. Two kinds of turn ending skip it: an interrupt and an API error. Claude Code provides separate events for those cases, `Interrupt` for an interrupted turn and `StopFailure` for a turn that ended because of an API error.